**My `/loop 5m` in Claude Code drifts earlier every run. Bug?**

It's intended. `/loop 5m` creates a session-scoped scheduled task with the cron expression `*/5 * * * *`, and Claude Code starts each of its runs 4 minutes 45 seconds after the previous one. The reason is prompt caching: a run that began exactly five minutes after the last would start after a five-minute prompt cache had already expired, so the run begins 15 seconds sooner.

This schedule is also exempt from the jitter delay that makes other recurring tasks start late. For example, this loop follows the 4:45 spacing and isn't delayed:

```text
/loop 5m check the deploy
```